An operations manager at a manufacturer has two automation ideas. One agent would write code for internal reporting tools. The other would decide alone when to override safety shutoffs on the production line. She wants to know which one suits a Claude agent.

The coding idea fits, and the shutoff idea does not. Agents excel at complex, knowledge-intensive, high-value work where mistakes won't cause major damage. Writing code is a perfect example: it demands significant expertise, yet errors can be caught and fixed without catastrophic consequences. Claude Code is an agent that does this type of work.

Agents should be avoided for high-stakes decisions where errors could have serious economic or safety impacts, which describes the shutoff override. For future proposals she can ask two questions: is the task complex and valuable, and is a mistake manageable when it happens?